A wholesale buyer phones Devika, a customer service lead at a footwear brand, to ask why his shipment hasn't left and whether there is enough stock to cover it. She wants an answer while he is still on the line.

Her company uses Fulfil, an ERP for e-commerce brands, and the Fulfil connector lets Claude answer from Fulfil's records on inventory, orders and purchasing. She asks in ordinary sentences, like the examples in the connector's listing. For the stalled shipment, the example is "Why hasn't order SO-8891 shipped?" For stock, it is "How many units of SKU-1042 are on hand in each warehouse, and how many are already allocated?" If she suspects late supplier deliveries, the purchasing example fits: "Which purchase orders are past their expected delivery date?" Devika substitutes her own order number and SKU.